**What is the Owkin thing in the Claude marketplace? Is it some kind of biology tool?**

Yes. Owkin is a connector listed on the Claude marketplace, and you can add it to Claude to interact with AI agents built for biology. The listing's tagline is "Interact with AI agents built for biology." The connector shares its name with the company behind it. According to the listing, Owkin builds AI agents for biology with two aims: to accelerate drug discovery and to de-risk clinical trials. Those aims are Owkin's own description of its work. The agent that the connector currently powers is HistoPLUS, which works with H&E slides from the TCGA database.